**Q: Java SDK, Managed Agents. How do I create the thing that stores MCP credentials?**

That object is a vault, the credential container in Claude Managed Agents. The Anthropic Java SDK exposes it in the beta namespace: call `client.beta().vaults().create(...)` with a `VaultCreateParams`, imported from `com.anthropic.models.beta.vaults`, and give it a display name.

```java
import com.anthropic.client.okhttp.AnthropicOkHttpClient;
import com.anthropic.models.beta.vaults.VaultCreateParams;

var client = AnthropicOkHttpClient.fromEnv();
var vault = client.beta().vaults().create(VaultCreateParams.builder()
    .displayName("Alice")
    .build());
System.out.println(vault.id()); // "vlt_01ABC..."
```

Vault IDs begin with `vlt_`, which makes them easy to tell apart from environment IDs (`env_...`). You use that ID later to add credentials to the vault and to attach the vault to a session.